With `MaxSessions 1` set in a host's `sshd_config`, a Claude Desktop device signs in more often for SSH remote sessions. Each connection or reconnection takes at least two sign-ins. Every terminal tab adds at least one more, and so does each session in which the user runs commands that start with `!`. The SSH server's log may show `no more sessions` when a macOS or Linux device detects the limit. That line can recur and needs no action.